Which posts ranked highest, how trends differ from one platform to another, and how two time periods compare are questions about social content performance. Answering them through Antwork, along with pulling engagement metrics, is the role of one skill in the Antwork social-media plugin for Claude: `antwork-analytics`.